The Beginner level of Anthropic's Prompt Engineering Interactive Tutorial is the first of the course's three levels, ahead of Intermediate and Advanced. It holds three chapters: Chapter 1, Basic Prompt Structure; Chapter 2, Being Clear and Direct; and Chapter 3, Assigning Roles. Each consists of a lesson and a set of exercises. The tutorial, a course on prompting Claude, is no longer maintained.